**Q: A colleague sent me an `az keyvault key create` line for our Claude key. What should it contain, and what does each flag do?**

For a Claude customer-managed encryption key (CMEK) in Azure Key Vault, the Bash command should look like this:

```bash
az keyvault key create \
  --vault-name <your-vault-name> \
  --name <your-key-name> \
  --kty oct-HSM --size 256 \
  --ops wrapKey unwrapKey \
  --tags anthropic-org-<ORGANIZATION_UUID>=true
```

`--kty oct-HSM --size 256` makes a 256-bit AES key, which needs a Premium vault. `--ops wrapKey unwrapKey` limits the key to wrapping and unwrapping. `--tags` adds the organization tag, which contains your Anthropic organization ID in lowercase without the `org_` prefix.

If your colleague wants RSA, replace `--kty oct-HSM --size 256` with `--kty RSA-HSM --size 3072` in a Premium vault or `--kty RSA --size 3072` in any vault.